Two groups use a video studio's shot-planning agent on Claude Opus 5.5. Producers chat steadily with an occasional break, while editors wait for a render before every message. One way of keeping the shared context cheap will not suit both.

The options are the 1-hour prompt cache or keep-alive requests, small calls sent with `max_tokens: 1` that refresh the 5-minute cache. In Anthropic's September 2026 runs on Claude Opus 5.5, keep-alives cost 8% to 18% less than the 1-hour setting with 5% and 10% of turns paused: 8% to 13% less at `medium`, the default effort, and 10% to 18% less at `high`. With a pause before every turn they cost more: 4% to 6% at 6 minutes, 9% to 10% at 20 minutes, and 56% to 58% at 45 minutes.

Keep-alives fit the producers' sessions, and the 1-hour duration fits the editors'.